**My Managed Agents session paused at a 50-cent cap. I bumped the cap to 51 cents and got a 400. Isn't old cap plus one enough?**

Often it isn't. In Claude Managed Agents (beta), the model request that crosses the cap runs to completion, so the consumed list cost (spend at public list rates) usually ends up a fraction beyond the old `max_list_cost`. A session capped at `"50"` can pause at `"53"`, and a new cap has to be strictly greater than the consumed cost.

Start from the session's reported `usage.list_cost` instead of the previous cap, and go at least one cent above it. The extra cent matters because the reported figure is rounded to whole cents and may be slightly under the exact amount that the check compares against. With a reported `"53"`, send `"54"` or more.